A first-time founder is about to raise money and has been told that investors will expect an organized place to read the company's key documents. While browsing the Claude marketplace he finds the Papermark plugin and wonders whether it is meant only for large investment firms or also for someone like him.

Papermark's listing names founders directly. It says the product is built for private equity, finance teams, venture capital and founders, so both sides of a fundraising conversation are among its stated users.

The listing also explains what he would be connecting Claude to. It calls the Papermark data room "the secure workspace where modern deal teams manage the documents that matter most." That wording is Papermark's own description of its product. The plugin connects Claude to that data room so the founder could manage it from Claude.